**`autoCompactEnabled` in Claude Code**

`autoCompactEnabled` is a Boolean setting that can go in any Claude Code settings file and defaults to `true`. While it is `true`, Claude Code compacts the conversation automatically as context approaches the auto-compact window, the fill level at which compaction happens. Setting it to `false` stops automatic compaction. In `/config` the key shows up as **Auto-compact**, and toggling that row writes the key to your user settings.

```json
{
  "autoCompactEnabled": false
}
```